A single hook output is enough to brief Claude on the branch, uncommitted files, and active issue, and also to title the Claude Code session `auth-refactor`. The object below, returned from a SessionStart hook, does both jobs:

```json
{"hookSpecificOutput": {"hookEventName": "SessionStart", "additionalContext": "Current branch: feat/auth-refactor\nUncommitted changes: src/auth.ts, src/login.tsx\nActive issue: #4211 Migrate to OAuth2", "sessionTitle": "auth-refactor"}}
```

The three lines of briefing, separated by `\n`, are the `additionalContext` value. The name comes from `sessionTitle`, which takes effect for new, resumed, and forked sessions.